A customer-support head wants to know on how many days in March each agent turned to Claude in Slack. Her assistant planned to fetch 31 daily reports and tick boxes by hand.

One date-range request to List User Activity (`GET /v1/organizations/analytics/users`) does this for a Claude Enterprise organization, using a key with the `read:analytics` scope. For users with a linked Claude account, `claude_tag_metrics.active_day_count` is 1 on a day of Claude Tag activity in Slack and 0 on other days. With `starting_date=2026-03-01` and `ending_date=2026-04-01` (the end is exclusive), the values are summed, giving the number of active days. Adding `group_by[]=rbac_group_id` produces grouped rows, where the figure totals every member's active days, so three agents active ten days each yield 30. Deployments without Claude Tag reporting omit `claude_tag_metrics`.